**Shell commands failing on Ubuntu despite installed sandbox packages**

An Ubuntu machine, version 24.04 or later, can have `bubblewrap` and `socat` in place while shell commands in Claude Desktop Code sessions still fail or run without the sandbox. The component that can cause this is AppArmor. Administrators on Ubuntu 24.04 allow the sandbox by adding an AppArmor profile for bubblewrap. The same step may not last on Ubuntu 26.04: any reboot or AppArmor reload can put Ubuntu's own bubblewrap profile in place of the added one, and the failures return.